A factory's maintenance-log summarizer runs as a plain Linux process on a bare-metal host. There are no namespaces or Kubernetes service accounts to identify it, yet it needs to call the Claude API with a SPIRE-issued identity.

Workload Identity Federation with SPIRE works anywhere SPIRE Agent runs, including virtual machines and bare-metal hosts. The process still needs a registration entry, which maps runtime selectors to a SPIFFE ID, the identity URI used in the Anthropic federation rule's `subject_prefix`. Outside Kubernetes, the selectors are host-level. A summarizer running as user ID 1000 is registered by passing `-selector unix:uid:1000` to `spire-server entry create`.

A `unix:path` selector is also available, with one extra requirement. The agent's unix workload attestor configuration must contain this setting:

```text
discover_workload_path = true
```